A `tool_result`, the reply a developer sends for a tool call, plays a specific role in programmatic tool calling on the Claude API: its text becomes the return value of the tool's async Python function in Claude's code. That function accepts a single dict of arguments and returns a string. When Claude's code needs structured data, it parses the string:

```python
rows = json.loads(await query_database({"sql": "<sql>"}))
```